On onboarding day at an architecture firm, one designer clicks **Restart** and still sees the standard Claude Desktop. Another can't sign in, because a message says the browser couldn't be verified.

Both symptoms have known fixes in a deployment run from the Enterprise Admin Console, where Anthropic hosts the organization's Claude Desktop 3P settings and the app downloads them after sign-in.

For the first designer, the administrator checks that the **Connection** page, under **Organization settings > Desktop 3P**, was actually saved. The designer then quits the app, reopens it, and restarts when prompted.

For the second, the network team allows three hosts:

```
captcha.claudeusercontent.com
hcaptcha.com
*.hcaptcha.com
```

These are among the hosts that devices must reach when a user signs in.